Omar manages loan servicing at a credit union and does not read code every day. He has been asked to judge the rules pulled from the servicing software, and he wants to know what he will see for each one.

The `modernize-review` command of the code-modernization plugin for Claude Code tells Claude to ask through the AskUserQuestion tool, a pop-up, and never in chat text. Each call holds up to four rules, with one question per rule. The header is the rule's id, such as `RULE-004`. The question itself contains the rule's title, its plain-English statement, its Given/When/Then in one line, and the cited lines in the form `file:line`. When a rule has a suspected defect or an SME question (one meant for a subject-matter expert), that appears in Omar's question too.